**I figured rootless Podman just needs user namespaces, so turning on `sandbox.allowNestedUserNamespaces` in Claude Code should fix it, right?**

No. User namespaces are not the only obstacle. The Claude Code sandbox stops rootless Podman and Buildah in other ways too, so permitting namespaces is the wrong fix for them. List those tools in `sandbox.excludedCommands`, the setting that runs matching commands outside the sandbox.

`sandbox.allowNestedUserNamespaces` (Linux and WSL2, Claude Code v2.1.305 or later) is meant for cases such as Chromium's and Electron's own sandbox, a nested bubblewrap, and `unshare`. Turning it on also loosens Bash sandboxing enough that code from a sandboxed command can run outside the sandbox, so enabling it for Podman or Buildah adds that risk while their other blockers remain.